**Q: What sign-in options did the Anthropic Python SDK pick up in May 2026? I'm especially wondering about OIDC federation and whether I can point it at one workspace.**

Version 0.98.0 of the Anthropic Python SDK, released on 2026-05-04, added three authentication features to the client: Workload Identity Federation, interactive OAuth and auth profiles. That release also added support for setting headers through environment variables. Workspace targeting was not part of that release; it followed a day later. Version 0.99.0, dated 2026-05-05, allowed targeting a workspace for the OIDC federation token exchange. If you need the exchange aimed at a particular workspace, 0.99.0 is the release that introduced it.